**Q: The address box in Code suggests pages I visited earlier. How long does Claude Desktop 3P remember those, and where?**

In Claude Desktop on third-party (3P) 20.3155.0 or later, the built-in browser keeps visited addresses on your device, encrypted, while **Keep cookies** in the pane's menu is **Shared**. The address box in **Code** then suggests pages that you visited in the last 30 days.

A shorter period can apply: if the configuration key `codeSessionRetentionDays` is shorter than that, the app deletes the addresses after that period. In a HIPAA-ready organization on the Enterprise Admin Console, the app doesn't keep visited addresses at all.